**Finding the right terminal Inspector tab for a job**

Running a tool with form-like inputs happens in Tools (`t`), and rendering a prompt with arguments in Prompts (`m`). Reading a resource belongs to Resources (`r`), while starting or ending a resource subscription belongs to Subscriptions (`u`). Verifying skill digests and frontmatter is done in Skills (`k`). Fetching a task's result, canceling it, or clearing finished tasks is done in Tasks (`s`). All are tabs of the MCP Inspector TUI, and Subscriptions, Skills, and Tasks depend on server support.